`skillListingMaxDescChars` is the Claude Code setting that configures the per-skill cap on text in the skill listing, the names and descriptions loaded into Claude's context. The cap is 1,536 characters and covers a skill's `description` and `when_to_use` text combined. It applies regardless of the listing's overall budget. Because of this limit, write the key use case first in those fields of `SKILL.md`.